Which TypeScript SDK release first let custom tools in Claude Managed Agents (beta) have permission policies, so that a call to one of your own tools can wait for approval? Support began with `@anthropic-ai/sdk` 1.19.0. The same number is the minimum for the reference custom tool loop, the client pattern recommended for apps that real users depend on when calls can need approval or take over 325 seconds. A project on any earlier release has to upgrade before it can run that loop.